`config.model` and `thinking_effort` are the values that the Agent SDK runtimes in Anthropic's anthropics/commerce-agents repository copy into the options. The hosted manifests express the model choice under different names, setting `model.id` and `model.effort`. On which values to use, the commerce-architecture skill of the commerce-builder plugin says: "Choose the values with your own evals."